A newsroom's data-journalism toolkit has modules written in different years. One targets Claude Opus 5 and never sets a token-spending level. Another targets Claude Opus 5.5 with a carefully tuned value. The maintainer hopes to upgrade both to Claude Opus 5.6 by editing the model string alone.

Both modules need their effort level retested, for different reasons. The first relied on a default, and that default moves: Claude Opus 5.6 defaults to `medium`, one level below the `high` default of Claude Opus 5 and earlier Opus models. The second keeps its explicit `output_config.effort` value, but a given level doesn't produce the same amount of thinking on Claude Opus 5.6 as on Claude Opus 5.5.

The maintainer should set `medium` explicitly on Claude Opus 5.6 and then test other levels on each module's tasks.